The Claude API's Archive Federation Issuer endpoint returns a `FederationIssuer` object describing the registered external OIDC identity provider. In the example 200 response, `type` is `"federation_issuer"` and `id` is `fdis_01SDCCSbTxrXDpWc1phhtcfK`. The other fields shown are `archived_at`, `archived_by_actor_id`, `check_jti`, `created_at`, `created_by_actor_id`, `issuer_url`, `jwks`, `jwks_polling_disabled_at`, `max_jwt_lifetime_seconds`, `name`, `poll_status`, `updated_at` and `updated_by_actor_id`.